Priya maintains a Mac desktop app for a tutoring company and has been asked to put video calls inside it using Zoom's software. She has the partner-built Zoom plugin for Claude installed and wants to know which official Zoom pages its macOS material draws on, so she can open them herself.

The file she needs is the macOS Reference Map, part of the plugin's Meeting SDK macOS skill in the anthropics/knowledge-work-plugins repository, at `partner-built/zoom-plugin/skills/meeting-sdk/macos/references/macos-reference-map.md`. It indexes two Zoom sources:

- Docs: https://developers.zoom.us/docs/meeting-sdk/macos/
- API Reference: https://marketplacefront.zoom.us/sdk/meeting/macos/annotated.html

The first address leads to the Meeting SDK documentation for macOS, and the second leads to the API reference. Priya can bookmark both, since these are the only two sources the map names.